A news startup tags articles with the Claude API, sending a long taxonomy at the start of every request. The cache for that taxonomy has been working well for weeks. The developer points the job at a different Claude model and assumes that the already-cached text carries over.

It does not, because the Claude prompt cache is scoped per model. What was cached under the first model is not shared with the second one.

This scoping is one reason to re-run the cache health check after any model decision. Following the switch, he confirms three things on the new model: cache breakpoints are set, the cached prefix has no dynamic content, and `cache_read_input_tokens` is nonzero in responses. He records cost figures for the new model only after that check passes. Otherwise a cache problem could be mistaken for the model itself being more expensive.